Up to 2.5x higher output speed can be had on Claude Platform under two conditions: the model must be a supported one, and the pricing is premium. The feature that provides it is fast mode. It bears on response speed, which is one of three factors in picking a Claude model. The other two are the features and capabilities the application needs and the cost, covering the development budget and the production budget.